`whiteboard_share_setting:write` is the classic Zoom OAuth scope described as "View and manage your whiteboard sharing settings". A second scope, `whiteboard_share_setting:write:admin`, is described as "View and manage account's whiteboard sharing settings". The classic scopes reference in the partner-built Zoom plugin for Claude associates each of them with one API, and it is the same one for both: Update whiteboard share setting.